**Four mistaken assumptions about multiagent sessions in Claude Managed Agents (beta)**

A coordinator is an agent that delegates to other agents, and its roster is the list it may delegate to. These corrections apply to the `multiagent_20261001` type, which needs the `managed-agents-2026-04-01` beta header that the SDK sets automatically. Amazon Bedrock accepts only the older `coordinator` type.

**"Delegation is a tool, so it goes in `tools[]`."**
It is configured elsewhere. `multiagent` is a top-level field accepted by both `agents.create()` and `agents.update()`. Within it, `subagents.predefined_agents` carries the roster, to a maximum of 20 entries.

**"I have to build the tools that the coordinator uses to hand off work."**
The coordinator's thread receives them from the platform. It calls `list_agents` to view the roster and `send_to_agent` to give a member a task or a message. The developer's part is a `system` prompt that says what to delegate and to whom, plus a clear name and description for each member.

**"An advisor is one more team member on the list."**
An advisor, which the agent consults in the middle of a turn, has a separate place in the block: the `advisor` member, written as `advisor: {"type": "enabled", "model": ...}`. It is not one of the entries in `subagents.predefined_agents`. Advisor models are unavailable on Amazon Bedrock.

**"I can build a tree of managers, and at worst the platform will flatten it."**
Only a single level of delegation is allowed, and nesting is rejected outright. If a rostered agent has `multiagent` set itself, as `multiagent_20261001` or as `coordinator`, the call that creates or updates the coordinator returns a validation error. Members of a roster must be agents without a `multiagent` block.